On a shared build machine, a developer of a recipe-planning app exports a test key, runs a diagnostic against Claude Sonnet 5.5, and finds that a different credential was used. A colleague had left a token in the environment.

The diagnostic is `drop_block_probe.py`, the probe for preserved thinking, the check that binds Claude's `thinking` blocks to the conversation before them. It calls `/v1/messages` with the `thinking-binding-controls-2026-08-01` beta and accepts two credentials:

- `ANTHROPIC_API_KEY`, sent as `x-api-key`
- `ANTHROPIC_AUTH_TOKEN`, sent as a bearer token

When both variables are set, the probe sends only the token. To run with the test key, the developer unsets `ANTHROPIC_AUTH_TOKEN` and leaves `ANTHROPIC_API_KEY` in place.